**Five search tools and two details tools for the Hugging Face Hub**

For finding things on the Hugging Face Hub from Claude, five search tools are available, and each name ends in `_search`: `model_search`, `dataset_search`, `paper_search`, `space_search` and `hf_doc_search`. Alongside them are two tools whose names end in `_details`, one for datasets (`dataset_details`) and one for models (`model_details`). These seven appear among the ten tools named by the Hugging Face listing in the Claude marketplace, at claude.com/marketplace/plugins/hugging-face.